**The quick wins follow-up in Claude persona work**

The quick wins follow-up uses support tickets to make a customer persona analysis in Claude immediately actionable. Once Claude has identified customer segments, ask it to pull the most common ticket themes for the largest one and to identify the product changes that would remove the top three issues. A sample prompt reads: "For the largest segment, pull the most common support ticket themes and show me which product changes would eliminate the top three issues."